# How to keep a list of live background tasks (TypeScript Agent SDK)

A host application that displays what is running in the background can build its list from `SDKBackgroundTasksChangedMessage`, a system message with subtype `background_tasks_changed`. It requires Claude Code v2.1.203 or later.

**1. Begin with an empty list.** No such message is emitted at startup. Clear the list each time the session's CLI process starts or restarts, and the next membership change fills it again.

**2. Listen for the message.** It fires when a task starts, completes or is killed, when a foreground agent moves to the background, and when a task's `description`, `ambient` or `parent_task_id` changes.

**3. Overwrite the list with each payload.** The `tasks` array is the whole live set. Replacing the cache is preferred to pairing `task_started` with `task_notification` events, because the next membership change then corrects any event the host missed.

```typescript
import { query } from "@anthropic-ai/claude-agent-sdk";

let live: { task_id: string; task_type: string; description: string }[] = [];

for await (const message of query({ prompt: "Audit the test suite" })) {
  if (message.type === "system" && message.subtype === "background_tasks_changed") {
    live = message.tasks;
  }
}
```

**4. Render each entry.** `task_id`, `task_type` and `description` are always present. `run_id`, `subagent_type`, `parent_task_id` and `ambient` are optional. On Agent SDK v0.3.293 or later, entries whose `task_type` is `"local_agent"` use `subagent_type` to name the subagent type, such as `general-purpose` or the name of a custom subagent.